The validate-data skill in Anthropic's Data Analyst plugin lays out an eight-step workflow for Claude to follow when reviewing an analysis:

1. Review methodology and assumptions.
2. Run the pre-delivery QA (quality assurance) checklist.
3. Check for common analytical pitfalls.
4. Verify calculations and aggregations.
5. Assess visualizations.
6. Evaluate narrative and conclusions.
7. Suggest improvements.
8. Generate a confidence assessment.